The `rbac_group_id` field on a Get Connector Usage row (`GET /v1/organizations/analytics/connectors`, Claude Enterprise plan, `read:analytics` scope) identifies the RBAC group that the row's usage is broken out for. It is a tagged identifier of the form `rbac_group_...`, spelled the same way as in the spend-limits API. The field is present only when the request grouped by `rbac_group_id`.